Server-managed settings and a Claude apps gateway's `code` settings take over from a device's Claude Code managed settings file in Code sessions of Claude Desktop on 3P. By default, sessions that receive them ignore the device's file, so that file doesn't stop users' hooks there. An administrator adds the same keys, such as `allowManagedHooksOnly`, to those settings too and leaves their `parentSettingsBehavior` as it is. These settings also apply to Claude Code outside Claude Desktop, for example in the terminal.